During a heated thread about the HubSpot plugin, a sales operations analyst sees another participant paste a contributor's personal email address into a comment without asking. She suspects this crosses a line and wants to confirm it.

The Code of Conduct for anthropics/claude-tag-plugins, Anthropic's repository of service plugins for @claude, lists this among its examples of unacceptable behavior: publishing others' private information, such as a physical or email address, without their explicit permission. The list has four other entries. One is sexualized language or imagery, and sexual attention or advances of any kind. Another is trolling, insulting or derogatory comments, and personal or political attacks. Public or private harassment is named as well. The final entry covers other conduct that could reasonably be considered inappropriate in a professional setting. Since the contributor never gave explicit permission, the pasted address falls under the private-information example.